**Making one skill available across Claude Tag channels**

Suppose an admin wants Claude to use the same skill in all channels under a scope, whatever code a given thread is about. Committing it to a project's `.claude/skills/` folder won't achieve that in Claude Tag, because skills stored there are active only while a session has that particular GitHub repository, and sessions begin with no repositories checked out. The mechanism for giving a skill to every channel under a scope is a skills repository.